`aud`, the audience claim of an Idira Secure Workload Access JWT-SVID (short-lived identity token), is expected to contain `https://api.anthropic.com` when the token is exchanged through Workload Identity Federation for Claude API access. If a decoded token lacks that value, request the JWT-SVID again with the Anthropic audience. In Python with py-spiffe, after setting `SPIFFE_ENDPOINT_SOCKET`, the request looks like this:

```python
from spiffe import JwtSource

with JwtSource() as source:
    svid = source.fetch_svid(audience={"https://api.anthropic.com"})
```